**Letter to a new teammate: reading our `AnthropicClient` calls**

Welcome. When you open our C# code, look at what follows `client.` in each call, because it tells you whether the feature is beta.

`client.Models` is the Models API. Our startup job prints every model ID and then fetches the one we run on:

```csharp
var page = await client.Models.List();
await foreach (var m in page.Paginate()) { Console.WriteLine(m.ID); }
var one = await client.Models.Retrieve("claude-opus-5-6");
```

`List()` hands back a page, and `Paginate()` is what you iterate with `await foreach`.

`client.Messages` is the non-beta Messages path, and our longest generations use it. You may expect a beta for 128k output tokens, but Claude 4+ models support that length natively. We set `MaxTokens = 128000` and stream. Please add neither an `output-128k-*` header nor the beta namespace for it.

`client.Beta.Messages` appears where we use server-side refusal fallbacks, which let another model serve a request that was declined. Those calls carry `Betas = ["server-side-fallback-2026-07-01"]`. One beta covers both spellings: `Fallbacks = new Default()` for the API's `"default"` form, and `Fallbacks = new([new("claude-opus-4-8")])` when our `claude-opus-5-6` request names its fallback. We can rely on them because we call the Claude API; the only other documented platform is Claude Models on Google Cloud (Anthropic managed).

Finally, `client.Beta.Agents`, `client.Beta.Sessions` and `client.Beta.Environments` belong to Managed Agents, a beta feature. They and some related namespaces all sit under `client.Beta`.